A platform engineer writes a script that lists the add-ons on each company laptop, and it fails on freshly set up machines because the folder it expects isn't there. In Claude Desktop on third-party (3P), plugins are stored in `local-agent-mode-sessions/.../cowork_plugins/` in the application-data directory, both those that users installed and those that the organization provisioned. The folder is created on the first plugin install, so her script should treat a missing folder as normal on a machine where no plugin has been installed yet. It also needs to allow for older copies: in Claude Desktop 20.10192.0 or later, the folder holds up to 20 earlier versions of each plugin that the user uploaded.